**My agent makes 30 API calls per task. Will caching help, or is it only for repeated prompts?**

*It edits code, runs a tool, reads the result and tries again. No two requests are the same, so I assumed Claude's prompt caching wasn't relevant.*

This is one of the scenarios it improves. In agentic tool use with many tool calls and iterative code changes, each step typically needs a new API call. The requests differ at the end, but caching works on the prefix they share, and the API can resume from it.

Conversational agents benefit similarly: caching lowers cost and latency in extended conversations, especially ones with long instructions or uploaded documents. In the Messages API you opt in with `cache_control`, while in Managed Agents caching is always on.